# How to put the Agent Proxy key into a Kubernetes Secret for the first time

Claude Code's self-hosted Agent Proxy sits between your self-hosted runners and the Anthropic API. When it runs in a Kubernetes pod, it reads its key from a file mounted out of a Secret. In the example Deployment, that Secret is `agent-proxy-key` in the `agent-proxy` namespace, and the pod stays in `ContainerCreating` until the Secret exists. Limit the pod's network access before you place the key.

1. **Settle the destination before the key exists.** Confirm three values: the cluster context, the namespace, and the Secret name. Then check that `kubectl` reaches that namespace.

2. **Issue the key.** The procedure is the one used when setting up the Agent Proxy on a VM. Type or paste the key only in your own terminal, and only at a prompt that reads it without echo.

3. **Create the Secret.** Fill in the three values from step 1 and run this in your own terminal:

   ```bash
   read -rs KEY && [ -n "$KEY" ] && printf '%s' "$KEY" | kubectl --context '<context>' -n '<namespace>' create secret generic '<secret>' --from-file=agent-proxy-key=/dev/stdin; unset KEY
   ```

   The command takes the key without showing it and creates a new Secret whose only content is the key, stored as `agent-proxy-key`.

4. **Check the proxy.** Open the log from the pod's first start and read the license and beta notices in it. Run the proxy's health checks, and then the listener checks that belong to starting and checking the Agent Proxy.

5. **Finish setup.** Point your runners at the proxy.